**Want to log the request ID whenever a federated exchange fails. Does every Anthropic SDK expose it?**

All except C# and PHP. The other SDKs give the request ID on the error, in the exception's response headers, or in the error's message. Every SDK gives the HTTP status and the error details from the response body. The error type for a failed Workload Identity Federation exchange is `WorkloadIdentityError`, with these language variants:

| Language | Type |
| --- | --- |
| Ruby | `Anthropic::Credentials::WorkloadIdentityError` |
| Go | `error` |
| Java | `UnexpectedStatusCodeException` |
| C# | `WorkloadIdentityException` |
| PHP | `OAuthException` |

For C# and PHP services, log the status and error details instead.